A ferry operator's script appends weather cancellations to its timetable agent's notes. Now and then an edit doesn't land, and the script's retry loop, which resends the identical request, gets nowhere.

The script updates a Claude Managed Agents memory store (beta) with a `content_sha256` precondition, a check that the stored content hash equals the one the caller read. When another writer has changed the content, the hashes don't match and the update isn't applied. The old hash describes text that has been replaced, so the correct response is to re-read the memory and redo the edit on the fresh state. In Python:

```python
fresh = client.beta.memory_stores.memories.retrieve(
    mem.id,
    memory_store_id=store.id,
)
client.beta.memory_stores.memories.update(
    memory_id=mem.id,
    memory_store_id=store.id,
    content=fresh.content + "\n14:00 sailing cancelled.",
    precondition={"type": "content_sha256", "content_sha256": fresh.content_sha256},
)
```

Both the new text and the hash come from the re-read.